**Q: I assumed we'd write our rules for sharing customizations on day one of the Claude Enterprise rollout. Isn't governance always the first step?**

Not in the recommended order for a Claude Enterprise rollout, where Governance is the third of five decisions, after Structure & Identity and Access. Governance settles who can build and share customizations, and how freely they can do so. The right answer depends on what access already reaches, meaning which surfaces (the places members use Claude) and connectors each group has been given. Define the groups, decide what each one can reach, and then decide how much freedom to build and share makes sense. Spend and Visibility follow.